Volunteers maintain a genealogy research assistant on Claude Haiku 5.5, and they want to know whether their history trimming harms earlier reasoning before they ask the treasurer for test money. Their saved request bodies are already in `captures/`.

Claude's token-counting endpoint, `/v1/messages/count_tokens`, gives that first answer for free. It samples nothing, yet it runs the preserved-thinking check, which rejects or drops a replayed thinking block when the system prompt, tools or earlier messages differ from those that produced it. The Python probe sends the captures there:

```text
python3 shared/preserved-thinking-migration/drop_block_probe.py captures/ --yes --count-tokens --mode error
```

Each 400 marks a break. Run this pass before a paid `/v1/messages` replay. It shows whether anything is broken and where, but the endpoint returns no `input_transformations`, so counting the dropped blocks still takes the paid replay.